**Why does the streaming tool runner need two loops?**

*I wrote one `for await` over the Claude tool runner and expected text events, but each item looks like a whole stream. What am I missing?*

Each item is a stream. The tool runner, a beta helper in the Claude API TypeScript SDK, works in iterations, one message each. With `stream: true`, the outer loop walks those iterations and an inner loop reads the events of the current one:

```typescript
const runner = client.beta.messages.toolRunner({
  model: "claude-opus-5-6",
  max_tokens: 64000,
  tools: [getWeather], // defined with betaZodTool
  messages: [{ role: "user", content: "Weather in Oslo?" }],
  stream: true,
});

for await (const messageStream of runner) {
  for await (const event of messageStream) {
    if (
      event.type === "content_block_delta" &&
      event.delta.type === "text_delta"
    ) {
      process.stdout.write(event.delta.text);
    }
  }
}
```

Also set `eager_input_streaming: true` on the tool so its input streams as it is generated.